An orchestra's music library uses Claude to catalog scores. The cataloging rules fill 320 lines, and the rules for rented parts come last. Sometimes Claude answers as though rentals were never covered.

These rules are a reference file in an Agent Skill, the package of a `SKILL.md` overview plus supporting files that Claude loads when needed. Claude may preview such a file with a partial read, and a preview of the opening lines gives no hint of what follows. Anthropic therefore advises starting any reference file longer than 100 lines with a table of contents:

```markdown
# Cataloging rules

## Contents
- Full scores
- Orchestral parts
- Arrangements
- Rented parts
```

With the list at the top, even a partial read shows Claude the full scope of the file. It can then read the whole thing or jump to the specific section it needs.